The technical lead at a small startup is planning a voice assistant that must answer while the caller is still on the line. Some parts need graphics processors, others need only ordinary ones, and he would rather not manage servers. He is looking for a Claude plugin that covers this kind of work.

Cerebrium Skills, a plugin in the Claude marketplace, matches that description. According to its listing, it is for deploying and operating real-time AI workloads on serverless GPU and CPU. Both verbs matter to him, since he has to launch the service and then keep it running.

The listing also names four endpoint types: REST, streaming, WebSocket and async. He can compare that list with the ways his application needs to talk to its models, then use the "Add to Claude" link at claude.com/marketplace/plugins/cerebrium-skills.